# Moving from Claude for Microsoft 365 to Claude for Google Workspace: a comparison

Teams that know Claude for Microsoft 365 will find some things shared with Claude for Google Workspace, the beta Claude sidebar for Docs, Sheets, and Slides, and some things missing.

| Topic | Claude for Google Workspace (beta) |
|---|---|
| Compliance API | Supported on Enterprise plans, with the same endpoints and Compliance Access Keys as Claude for Microsoft 365 |
| Third-party inference | Not supported, although Claude for Microsoft 365 supports it |
| "Work across apps" | Not available, because it is a Microsoft 365 feature |
| Word, Excel, PowerPoint files | Must be converted to Google formats first |

**What carries over.** An Enterprise organization can retrieve Google sessions through the Compliance API, with prompts, responses, tool calls, and Claude's edits. Customer-managed encryption keys (CMEK) are supported for Enterprise as well: conversation data stored by Anthropic is encrypted under the customer's key without extra configuration.

**What doesn't.** Third-party inference covers Amazon Bedrock, Google Cloud Vertex AI, Azure AI Foundry, and LLM gateways. The Google extension works with none of them yet, so every user signs in with a Claude account. "Work across apps", which hands a task between Excel, Word, and PowerPoint, is absent too.

**Existing Office files.** Opening a Word, Excel, or PowerPoint file inside Docs, Sheets, or Slides is not enough, because Google doesn't support extensions in those files. Use File > Save as Google Docs, Save as Google Sheets, or Save as Google Slides, and open Claude in the resulting file.

**Working environment.** Use Chrome, Edge, or Safari. In Firefox, which this beta doesn't support, the sidebar loads but actions do not complete. The sidebar has no voice dictation.